# Briefing: Bolt by StackBlitz

**Company.** StackBlitz is a software startup in North America and the subject of an Anthropic customer case study on the Claude Agent SDK.

**Product.** Its tool Bolt is a vibe coding product, meaning that people build full applications by describing them in natural language. Database, payment and deployment integrations come built in, and the Claude Agent SDK powers the product.

**Featured capability.** The case study presented a design system agent as Bolt's newest capability. With it, product managers (PMs) and designers produce prototypes that are on-brand and production-ready, and they write no code to do so.

**Model.** StackBlitz selected Claude Opus 4.7 for the design system agent. The agent's research phase demands sustained reasoning, and Founding Engineer Dominic Elm said that Claude Opus 4.7 "showed the best results overall" for it.

**Reported results.**

- More than 10,000 users had uploaded their own design systems to Bolt.
- StackBlitz saw roughly 90% cache efficiency on the Agent SDK, which cuts inference costs in high-traffic workflows and keeps them manageable in long-running ones.

**Intended handoff.** "The idea is that Bolt can generate a prototype that is not just a throwaway," Elm said. "You can take it and hand it to an engineer and they can ship that code almost as-is to production and just connect the business logic to the components."

**Stated goal.** Elm put the aim this way: "The goal is to get PMs and designers actually integrated into the development lifecycle and able to contribute to production code."